Nutshell CRM is a listing in the Claude marketplace that links Claude with a user's account in Nutshell, a CRM (customer relationship management) system. Once the connection is in place, the user can search leads, contacts and companies, pull sales reports and review deal timelines. All of this happens inside the chat with Claude, so the user does not have to leave the conversation to reach the CRM data.